**The `bin/` directory and plugin installation**

A `bin/` directory at the top level of a Claude plugin folder blocks installation on claude.ai and in Cowork. The effect is stronger than with components that an app merely ignores, such as a local MCP server in chat: with a top-level `bin/`, those two apps won't install the plugin at all. Leave this directory out of any plugin meant for claude.ai or Cowork users.